The Hermoso Creators & Affiliates plugin in the Claude marketplace includes four components. One is Hermoso Creator Campaigns, which connects to app.hermoso.ai. The other three are skills: find-creators, which finds creators for a brand; review-campaign-posts, which reviews what creators submitted to a campaign; and run-creator-campaign, which sets up and runs a creator campaign.